**Q: I manage our Enterprise plan rollout, and we already organize members by role. Does Claude Tag let us gate Slack usage by role, so only some groups can call on Claude?**

Yes. On Enterprise plans, an Owner can use **Restrict to roles with Claude Tag access**. With that restriction in place, Claude in Slack is limited to members whose role grants the **Claude Tag in Slack** capability. A member whose role lacks that capability falls outside the limit and can't invoke Claude.

The setting is on the **Advanced** tab of the **Slack** page, which opens from the **Slack** row on the **Channels** tab under **Claude's access**. It governs DMs as well as channels. Without it, the default holds: anyone in the connected Slack workspace can invoke Claude in channels.